Closing resources is part of streaming a tool loop in Java: each turn with Claude opens a separate response stream, and your code is responsible for closing it once the events are read. A try-with-resources block inside the loop handles this per turn. The streams come from the beta tool runner in Claude's Java SDK, where `runner.streaming()` on a `BetaToolRunner` supplies one `StreamResponse<BetaRawMessageStreamEvent>` for every turn.

```java
for (StreamResponse<BetaRawMessageStreamEvent> stream : runner.streaming()) {
    try (stream) { // closes this turn's StreamResponse
        stream.stream().forEach(event -> IO.println(event));
    }
}
```